`schema_version`, `case_id`, `submitted_at`, `determination`, `policy_categories` and `verdicts` are the only fields allowed in a response to a Safety Case, the report of possible misuse from Enterprise Frontier Safeguards (EFS) on Amazon Bedrock. `schema_version` is `1`, and `case_id` holds the ID from the Case file. A response that includes any other field is dropped. This one reports no violation:

```json
{
  "schema_version": 1,
  "case_id": "<id from the Case file>",
  "submitted_at": "2026-12-17T19:12:40Z",
  "determination": "no_violation",
  "policy_categories": [],
  "verdicts": []
}
```